Test results for an elevator maintenance firm's Slack admin library look odd: every removal passes, while every create or update sent as a `POST` fails with `403`. Even the test that resets a setting to empty fails.

The library wraps the Claude Tag API, a beta for Claude Enterprise organizations only. The failing responses carry `compliance_configuration_restricted`:

```text
this organization's compliance configuration does not let Claude Tag store anything new
```

This pattern matches a restricted compliance configuration, such as zero data retention. Under one, the API refuses every `POST`, including a request that only clears a value, and keeps accepting `DELETE`. Such an organization can also remove a channel while Claude is on in it, which other organizations can't do.

A customer-managed encryption key can produce the same code for some requests. Either way, the Anthropic account team can say what the organization can change.